**Q: What arguments does LSEG's `/research-equity` take?**

The command, part of the partner-built LSEG Financial Analytics Plugin in Anthropic's financial-services GitHub repository, declares this argument hint:

```
argument-hint: "<ticker e.g. AAPL> [period e.g. FY2024-FY2026]"
```

A ticker comes first, and a period such as `FY2024-FY2026` can follow it. The ticker is required and the period is optional. An invocation that follows the hint looks like this:

```
/research-equity AAPL FY2024-FY2026
```

For domain knowledge on fundamental analysis and on interpreting analyst estimates, the command points to the plugin's **equity-research** skill. The command file itself lays out the workflow of data calls and the format of the report.